The system card for Claude Mythos 5.2 is a joint document that also covers Claude Fable 5.2. It contains the safety evaluations and the deployment decisions for both. Mythos 5.2 is the same model as Fable 5.2, offered only to verified organizations. Anthropic publishes the card at `https://www.anthropic.com/document/claude-fable-5-2-mythos-5-2-system-card`.